The data-visualization skill in the Data Analyst plugin of Anthropic's anthropics/knowledge-work-plugins repository defines three color palettes in its Python setup and labels them colorblind-friendly. The categorical palette is a list of six hex colors, the sequential palette is `'YlOrRd'`, and the diverging palette is `'RdBu_r'`.

```python
# Colorblind-friendly palettes
PALETTE_CATEGORICAL = ['#4C72B0', '#DD8452', '#55A868', '#C44E52', '#8172B3', '#937860']
PALETTE_SEQUENTIAL = 'YlOrRd'
PALETTE_DIVERGING = 'RdBu_r'
```